**`ConnectTimeout` values for Claude Desktop SSH**

`ConnectTimeout` is the `~/.ssh/config` setting to increase when a Claude Desktop SSH connection times out, for example with `Connecting to <host> timed out`. Through a jump host (an intermediate machine) or a `ProxyCommand`, set it to more than 90 seconds, and add any time the jump host waits for you, such as for an approval on your phone. For a remote machine that takes over 30 seconds to respond, choose more than its response time, because Desktop's default `ssh` timeout is 30 seconds. An approval wait on the remote machine itself stays capped at 75 seconds.